**Q: My understanding is that with Stagehand in Claude Code I don't have to manage tabs or close out browser sessions myself. Is that correct?**

Yes. The Stagehand plugin, which gives Claude Code browser automation through natural language, handles both tab management and session cleanup automatically, according to its listing in the Claude marketplace. The listing names a third chore in the same group: pagination, meaning content that is split across several pages. All three are taken care of by the plugin as Claude carries out the web task you asked for, such as extracting data or navigating a site.